**Way to get the org limits for just one model, without scanning the whole list?**

Pass the `model` query parameter to the organization endpoint of Claude's Rate Limits API, `/v1/organizations/rate_limits`. It accepts any model ID or alias and narrows the response to the entry containing that model. In the Python SDK, with an Admin API key in `ANTHROPIC_API_KEY`:

```python
import anthropic

client = anthropic.Anthropic()

rate_limits = client.organization.rate_limits.list(model="claude-opus-5-6")

for entry in rate_limits:
    for limit in entry.limits:
        print(f"{limit.type}: {limit.value}")
```

What comes back is the entry for the model's rate limit group, meaning the set of model versions that share those limits. Its `models` list can therefore name other models alongside `claude-opus-5-6`.